**Stop emailing the helper file around**

Dmitri built a Claude Code helper that knows the conventions of his team's inventory app. He has been pasting the file into chat whenever a teammate asks, and it also shows up in his unrelated hobby repositories.

Both problems come from where the file lives. His helper is a user subagent: it sits in `~/.claude/agents/`, so it is personal and available in all of his projects. A project subagent, stored in the project's `.claude/agents/` directory, is the better fit for something specific to one codebase.

Dmitri moves the file from `~/.claude/agents/` into the inventory app's `.claude/agents/`, which scopes it to that single project. Then he checks it into version control, so the team can use it and improve it together. Helpers he wants everywhere stay in `~/.claude/agents/`.